# Exercise set: four last responses

In Resumable Messages (beta, Claude Messages API, header `resumption-2026-10-08`), a paused response can carry a resumption token that lets the next request continue the same assistant turn. Each response below came back with no token of type `available`. Decide what the application does, then read the answer.

**1. `stop_reason` is `server_timeout`.**
The turn can't be resumed from this response. A timeout, like `max_tokens` and `pause_turn`, doesn't guarantee a token. Apply the handling for `server_timeout`, the same way you would look up the handling for `tool_use`, `refusal` or `model_context_window_exceeded`.

**2. `stop_reason` is `max_tokens`, and `content` is `[]`.**
An empty array is a valid result. Claude stopped inside a block, and `content` omits a block in that state. The partial output is in `incomplete_content` and in the stream events of that block, and you may show it to the user. Then follow the handling for `max_tokens`.

**3. `stop_reason` is `refusal`, `content` holds a `tool_use` block, and a text block was cut off.**
Leave the tool call unexecuted. Keep the cut-off text off the screen as well: `refusal` is the single stop where the permission from exercise 2 doesn't apply. Follow the handling for `refusal`.

**4. The response is a `schema_enforcement_failed` case.**
This is rare. Throw the response away. Its `content` doesn't join the `assistant` message that collects the turn's blocks, and none of its tool calls run.

Exercises 3 and 4 both forbid running tools, and exercise 4 additionally calls for discarding the response.